Some Claude API calls answer a person who is watching the screen, while others, such as tagging an archive of old support tickets, have nobody waiting on the result. Sorting a workload along this line shows which portion could move to batch processing and which could not, given that batching adds delay. In a cost profile estimated from the application's code, this sorting is the latency tolerance check.